An IT administrator is asked to approve a link between Claude and the company's CRM. Before saying yes, he wants to know what kind of connection it is and what role the CRM would play.

The CRM is Close, and the link is the Close MCP server. Its Claude marketplace listing describes the server as "a secure, standardized interface that lets Claude directly access and interact with your Close data." The connection runs over the Model Context Protocol (MCP). According to the listing, the purpose of connecting Close to Claude this way is that Claude "can use Close as a trusted system of record." For the administrator's review, that gives three points as the listing states them: the protocol is MCP, Claude's access to Close data is direct, and Close serves as the system of record.